**Recipe: installing and editing plugins in Claude Code 2.1.339**

A marketplace is where Claude Code installs plugins from, and it can be a local folder. Claude Code 2.1.339 (December 7, 2026) changed installing, loading and editing plugins, plus one path detail that affects hooks and permission rules on Windows.

**Install.** Type the command with the plugin's name and its marketplace:

```
/plugin install <name>@<marketplace>
```

Earlier versions opened the details screen at this point. From 2.1.339, the typed command installs right away at user scope, so check the name before you press Enter.

**Load.** Open sessions pick up a newly installed plugin on their own. They no longer ask first, and they no longer wait for `/reload-plugins`.

**Edit.** Suppose the plugin comes from a local marketplace folder and you ask Claude to change one of its files. Expect an approval request. The release made such edits ask first in default mode and also in accept edits mode.

**Check Windows paths.** Some Windows machines have a `%TEMP%` value with a short name in the 8.3 format. On those machines Claude Code changed its temp paths to long names. If a hook or a permission rule names the short path, make it name the long path as well.

The steps differ in where they stop for you: installing by typed command and loading into open sessions proceed directly, while editing a locally loaded plugin waits for approval in those two modes.